**Writing a converter for old computer use configs**

*We have dozens of saved tool definitions for Claude computer use, and I'm scripting the move to `computer_toolset_20260801`. Which keys should the script delete?*

Delete five of them: `name`, `display_width_px`, `display_height_px`, `display_number` and `enable_zoom`. All five belong to earlier versions of the computer use tool. The toolset entry doesn't ignore them: if even one survives the conversion, the Claude API rejects the request with an `invalid_request_error`.

None of the five needs a renamed equivalent on the entry. The toolset version fixes the member names, coordinates follow the screenshots your application returns, and zoom is now a member tool controlled through `configs`. A converted entry can be as short as this:

```json
{ "type": "computer_toolset_20260801" }
```